Not one flagged message will open in a language-tutoring company's review queue. Each fetch gives 404, across every case the engineer tries.

When all message reads (Safety Cases API requests to read a flagged message) return 404, start by checking the requests against the limits on message reads, then try again later. On Claude Platform, also confirm you are sending an access token for flagged messages, since a Developer API key produces this error.

Should the errors continue, contact your Anthropic account team about two possible causes. Anthropic may not have turned on message reads for your organization. Alternatively, your organization may no longer have Anthropic's approval to turn off Anthropic Human Review. Both concern the organization's standing with Anthropic, so the tutoring engineer should name them both when writing to the account team.